Fast mode, which a request selects with `speed: "fast"`, was removed for Claude Opus 4.8 on November 30, 2026. Sending that setting to `claude-opus-4-8` now returns an error, while the model itself is still available. Developers have two paths. Removing `speed` from requests lets them stay on Claude Opus 4.8, and migrating to Claude Opus 5.5 lets them keep `speed: "fast"`.